**Generating output longer than `max_tokens`**

A response from Claude sometimes needs to run longer than the `max_tokens` limit allows. In May 2024, the Claude Cookbook published a tutorial that addressed this by pairing message continuation with a prefill technique to produce the longer response. The tutorial's title is "Sampling responses from Claude beyond the max tokens limit".